**Textbook passage: the date stamp in Claude Haiku 4.5 identifiers**

A *pinned snapshot* is one exact version of a model, and an *alias* is a shorter name that resolves to a snapshot. On the Claude API, the snapshot of Claude Haiku 4.5 is `claude-haiku-4-5-20251001`. The alias `claude-haiku-4-5` exists for convenience and leads to that same snapshot, so a developer who wants the version spelled out in code passes the dated form.

The stamp `20251001` also appears on three cloud platforms, each of which frames it differently:

- **Claude Models on Google Cloud (Anthropic managed)** uses `claude-haiku-4-5-20251001`, character for character the Claude API snapshot ID.
- **Claude Models on Google Cloud (Google managed)** uses `claude-haiku-4-5@20251001`, with an at sign where the other Google Cloud offering has a hyphen.
- **Amazon Bedrock (bedrock-runtime)** uses `global.anthropic.claude-haiku-4-5-20251001-v1:0`, adding a prefix and a `-v1:0` suffix.

A team on Google Cloud therefore needs to know who manages its offering before it can write the ID.

The digits resemble October 1, 2025, but they should not be read as the release date: Claude Haiku 4.5 was released on October 15, 2025. Pinning also does nothing to extend the model's life. Its status is Active (legacy), which means that it remains available although a newer Haiku model exists, and its retirement is set for not sooner than October 15, 2026, one year after release. Anyone who maintains one of these dated strings should consider migrating to Claude Haiku 5.5, the current Haiku model.